**Q: Our finance team needs a certain Claude plugin and it's clutter for everyone else. Can one team have it while the others never see it?**

On an Enterprise plan, yes. You can give a user group its own availability for a plugin, separate from the organization-wide one. In your case, the finance group could be set to **Installed by default** while the plugin is **Not available** to the rest of the organization. You do this with **Group access…** in the plugin's menu, on the **Inventory** tab or the **Plugins** page in **Organization settings**.

Team plans have no group setting. On Team, you can pilot a plugin with a few people by uploading it to your own account and sharing it with them, with **User-created skills** or **Members can create plugins** turned on.